**Q: A friend's company has Premium seats on Claude Enterprise. We're signing our first Enterprise contract, so can we order Premium too?**

No. Standard and Premium are legacy seat types, and new Claude Enterprise contracts can't include them. They exist only at organizations that were provisioned with them before the transition to usage-based billing, which is likely your friend's situation. New Enterprise plans use the single Enterprise seat; HIPAA-ready organizations are an exception and get separate Chat and Chat + Claude Code seat types.

An existing customer can tell which model it's on by opening **Organization settings > Members**. If Standard and Premium seats appear there, the organization is on one of the older seat-based Enterprise plans, whose billing structure differs from the usage-based model.